Before a board meeting, the operations director of a bus company is comparing tools and asks what the Operations plugin from anthropics/knowledge-work-plugins knows about things that could go wrong, about formal obligations, and about allocating people and money. Three of its skills, the domain knowledge that Claude uses automatically when relevant, answer those points.

The `risk-assessment` skill is for identifying, assessing and mitigating operational risks, with risk registers, impact analysis and controls. The `compliance-tracking` skill tracks compliance requirements: audits, certifications, regulatory deadlines and policy adherence. The `resource-planning` skill plans and optimizes resource allocation across capacity, utilization, forecasting and budget.

The director's company has connected none of its systems to Claude, and that is no obstacle, because every skill in the plugin works without integrations.